Onboarding notes for a ferry-timetable assistant tell new hires to keep a printed list of Claude request fields beside the keyboard. The editor can supply that information. Requests and responses in the Anthropic Python SDK are typed: nested request parameters are `TypedDict`s, and responses are Pydantic models. Those types provide auto-complete and documentation inside the editor while a developer writes a call such as `client.messages.create(...)` or reads `message.content`.

The team works in VS Code, where one more step makes type errors visible. Set `python.analysis.typeCheckingMode` to `basic`:

```json
{
  "python.analysis.typeCheckingMode": "basic"
}
```

With that value in place, VS Code displays type errors as the code is written, which helps the team catch bugs earlier. The onboarding notes can replace the printed list with this single setting.